**Briefing: Claude Home Screen widgets (announced December 14, 2026)**

On December 14, 2026, Anthropic announced that people can ask Claude to build custom widgets for the Home Screen of an iPhone, iPad, or Android device. The feature launched in beta for subscribers on the Pro, Max, and Ultra plans, and using it requires an updated Claude app.

**What the widgets are.** They are personal widgets for things a user wants to check quickly on a phone, such as notes for the next meeting or the tasks left before a launch. The user tells Claude what the widget should show and how it should look, asks for any changes, and adds the finished widget to the Home Screen next to the apps already there.

**What Anthropic demonstrated.** The announcement showed four widgets made with Claude:

- A meeting prep widget showing what to know before the next meeting, with a button to join.
- A launch countdown that also lists the work remaining.
- A store orders widget on Android, where the user scrolls through orders and asks Claude questions about them.
- A retro pickleball scoreboard that tracks wins and losses.

Anthropic published the prompt behind each one and said users can start from the same prompts, though their widgets may look different.

**Limits at launch.** Anthropic attached three cautions to the beta. Claude may not get a widget right on the first try. Widgets could not yet be shared. Most health and finance connectors were not supported.